A company is reorganizing its Slack workspace over a weekend, and the chief of staff wants Claude fully paused, private chats included, without visiting every channel. Claude Tag, which is Claude working in Slack on Team and Enterprise plans, has one switch with that reach: `Enable Claude Tag`, at the top of the Claude Tag admin page (labelled `Enable Claude Tag for your organization` on the earlier admin page). Turning it off is an enforced control that stops everything, direct messages included. While it's off, every mention and direct message gets a reply saying that Claude Tag has been turned off for the organization. An Owner can turn it on again. It isn't the same switch as `Enable Claude Tag in Slack` on the Slack page.